The finance lead at a small weather-data startup is closing the books and wants to know what the company is spending on its cloud analytics database. She does not write SQL and would prefer to ask a question in words. Because the database is in ClickHouse Cloud, the ClickHouse connector for Claude covers this. Reviewing ClickHouse Cloud billing costs is one of its listed abilities, and its tools include `get_organization_cost`. Once the connector is added to Claude, she asks in natural conversation about the costs of the company's ClickHouse Cloud organization. The same connector also browses organizations and services, with tools such as `get_organizations` and `get_services_list`, so she can see which ones exist while she reviews the billing.